**Q: I own a Team workspace. I want people to keep Cowork but not have it running on Anthropic's servers. Do I have to disable Cowork completely?**

No. Cloud sessions, where Claude Cowork tasks run on Anthropic's infrastructure, have their own organization-wide toggle on Team and Enterprise plans. It's called "Run Cowork in the cloud," and it sits in **Organization settings > Cowork**, separate from the toggle that makes Cowork available at all. On Team plans it's on by default, so cloud sessions are allowed unless someone has changed it. As an owner you can turn it off at any time from that toggle. Enterprise plans differ in that it starts off.